Gabriela manages a shared agent platform for five product teams and maintains a wiki table of every place where agents keep their notes. The table goes stale whenever a team adds a store or renames one without telling her.

Two activity types in the Claude Compliance API feed signal when the table needs a refresh. `platform_memory_store_created` records that an agent memory store was created. `platform_memory_store_updated` records that a store's name, description, or metadata was updated. Both are returned by `GET /v1/compliance/activities`, and both identify the store with `memory_store_id`.

```
GET /v1/compliance/activities?activity_types[]=platform_memory_store_created&activity_types[]=platform_memory_store_updated
```

Gabriela keys her table on `memory_store_id`, since a store's name can change. A created activity adds a row, and an updated activity flags a row for review. Her job pages until `has_more` is `false` so that it misses nothing.